**Q: When I run `/scaffold-commerce-agent`, should I come prepared with traffic estimates and a choice of model tier?**

You don't need them for the interview. The `/scaffold-commerce-agent` command, part of the commerce-builder Claude Code plugin in the GitHub repository `anthropics/commerce-agents`, tells Claude not to ask about scale, cost or model tier. Its stated reason is that the config defaults hold until evals say otherwise. The interview covers other ground, including the role (shopping agent, merchant agent or both), the language, where the agent runs, the systems behind each backend method, identity, surfaces, the domain, the flows in v1 and memory. The plugin has a separate command, `/author-commerce-evals`, for building the eval suite.